**A Windows clone with a one-line `CLAUDE.md`**

Suppose a teammate on Windows clones a repository and finds that `CLAUDE.md`, the instruction file Claude Code reads, contains one line and none of the project's instructions. This happens when `CLAUDE.md` was committed as a symlink to `AGENTS.md` and Git's `core.symlinks` isn't enabled, since Git then writes the link out as plain text. Creating the link on Windows takes Administrator privileges or Developer Mode. For any repository with Windows users, skip the symlink and make `CLAUDE.md` an ordinary file containing the `@AGENTS.md` import:

```markdown
@AGENTS.md
```